# Timeline: a custom tool call that needs permission

This timeline follows one `agent.custom_tool_use` event for a tool named `publish_post`, with `evaluated_permission` set to `ask`, through a Python client. The Claude Managed Agents session was created with `async_tools={"type": "enabled"}`, so the approval holds this call while the agent's other work continues.

**Arrival.** The client stores the event in the `asked` dictionary and starts the approval on a daemon thread: `threading.Thread(target=confirm, args=(event,), daemon=True)`. If nobody answers, the program can still exit.

**Decision.**

```python
def confirm(call) -> None:
    try:
        with approval_lock:
            result = "allow" if approve(call) else "deny"
    except Exception:
        result = "deny"
    if result == "allow":
        approved.add(call.id)
    send({"type": "user.tool_confirmation", "tool_use_id": call.id, "result": result})
```

`approve` is the developer's code: a prompt to a person or a rule, returning a denial when unattended. `approval_lock` is a `threading.Lock` that presents prompts one by one, and `send` wraps `client.beta.sessions.events.send`. A crash in `approve` counts as a denial. The ID enters `approved` before the allow goes out.

**Echo.** The server echoes the `user.tool_confirmation`. The client removes the call from `asked` and goes on only when `event.result == "allow"` and the ID is absent from `closed`, the set of calls with results.

**Execution.** The tool's function starts with `threading.Thread(target=run, args=(call,))`. This thread isn't a daemon, so the process stays up until it finishes. `run` makes the third check: an ID missing from `approved` produces an error result containing "this client didn't approve the call", and the tool never executes.

**Reply.** One `user.custom_tool_result` closes the call. It carries the tool's text, or "(no output)" if that is empty, with `is_error` False. After an exception it carries `f"{call.name} failed: {error}"` with `is_error` True, and the agent reads that text.